# How to respond when Claude Tag gives a wrong answer

Claude Tag, which brings Claude into Slack, offers several ways to react to a bad reply. They have different effects, so choose by the outcome you want.

**To get a corrected answer,** @-mention Claude in the same thread and explain what was wrong. This works even in a muted thread, because the mention unmutes it.

**To rate the reply and silence Claude in the thread,** select the thumbs-down button. Some replies carry a thumbs-up and a thumbs-down button for rating. Once anyone selects thumbs-down, the thread is muted: Claude stops posting there and leaves a notice starting with `:mute: Claude is muted in this thread`. Only the button does this. Reacting with the 👎 emoji leaves the thread unmuted.

**To bring Claude back afterward,** either @-mention it in the thread with your next request or send this in the thread:

```text
@Claude !unmute
```

**To tell the team that builds Claude Tag,** use the feedback command:

```text
@Claude !feedback
@Claude !feedback the channel summary skipped the pinned thread
```

Both forms open a feedback form in Slack, accompanied by a note describing what the report includes. In the second form, the words after `!feedback` become a starting draft, and you can edit that draft before you submit it.

Available commands can vary by workspace, and `@Claude !help` lists yours. In a Slack Connect channel, meaning one shared with another company, `!unmute` works but `!feedback` doesn't, and people from the other company can use only `!help`.